**No account switch for server-run jobs**

Looking for a toggle after a task-only tool failed in a new Free plan chat in the unified Claude experience won't help, because none exists. The same goes for recurring work scheduled from Cowork or from a chat. What works is running the tool on a paid plan from a terminal session of Claude Code. In those two places availability varies by account, and only some accounts have MCP tasks, the long jobs that a Model Context Protocol server runs itself.